A tool search tool counts as the non-deferred tool that the `tools` array should hold when a Claude API conversation uses the `inline-tools-2026-09-15` beta to define tools in messages. Any tool without `defer_loading: true` serves equally well; one is enough. With none, the request is a 400 unless it sends that beta header and has a `tool_addition` block in `messages`. Even when it is accepted on those terms, the first tool defined by value, meaning with its full definition in a message, costs one full cache miss.